# Pull request description: stop pasting the shipments table into the prompt

**Service:** logistics Q&A bot, Claude Sonnet 5 through the Claude API

**What changes.** The bot currently inlines `shipments.csv` into every request and asks Claude for totals, filtered counts and per-carrier breakdowns. After this change, the file is uploaded with the Files API and Claude queries it through code execution, so the arithmetic runs as code and the rows stay out of the prompt.

**Why.** Anthropic ran a test close to our workload: 25 aggregate questions (sums, filtered counts, group-bys and a date filter) against a public CSV of 1,862 rows, graded against answers that pandas computed.

| Approach, Claude Sonnet 5 | Correct | Run cost |
| --- | --- | --- |
| Table pasted into the prompt | 7 of 25 | $5.01 |
| Files API upload plus code execution | 25 of 25 | $0.40 |

The pasted version carried roughly 91,000 input tokens of table on each request. The upload cost about a twelfth as much, and Claude Opus 5 behaved the same way.

**Limit of that evidence.** Prompt caching was off in both arms of Anthropic's test, and our bot has it on. Token-trimming changes interact with the prompt cache and with one another, so the twelvefold figure is not a forecast for this service.

**Verification before merge.**

1. Replay a fixed set of questions on both branches and compare the total cost of each run, since the net effect is what counts.
2. Grade the answers against values computed directly from the file.
3. Run cache diagnostics to confirm that the cached prefix, the unchanged opening part of the request that the cache matches, still gets read after the table is removed.